Some deployments of the Claude apps gateway need to tell people apart by something other than the `sub` claim in their id_token. An organization on Microsoft Entra ID, for instance, might want to use Entra's `oid` claim. Claude Code 2.1.312 made this possible by adding a gateway setting for identifying people by a different claim, named `oidc.user_id_claim`.